**My static prompt for Claude is a style guide block followed by a glossary block, and neither ever changes. One marker each, right?**

A single marker on the glossary is enough. With prompt caching on the Claude API, most prompts need just one cache breakpoint (a `cache_control` marker) at the end of the static content. Cache writes occur only at the block you mark, so mark the last block that stays identical across requests, and every subsequent request reads that same entry. In Python, the `system` parameter would look like this:

```python
system=[
    {"type": "text", "text": style_guide},
    {
        "type": "text",
        "text": glossary,
        "cache_control": {"type": "ephemeral"},
    },
]
```

Anything that varies per request, like the incoming message, stays after that block.